A ski resort's snow-report generator has two parts, and both call a Claude model numbered 4.6 or lower on Amazon Bedrock. One part goes through an Anthropic SDK, and the other sets the API version by hand. A routine cleanup ticket says to bring every dependency and version string up to date.

These two parts should be left out of that ticket. Amazon Bedrock offers Claude API version `2026-10-21` only for Claude 4.7 and later models, so calls to older models keep the API version they use today.

For the SDK part, that means staying on the installed SDK version, since an SDK's requests use the API version that was current when its major version was released. The hand-written part keeps sending the version it already sends. Switching to a Claude 4.7 or later model is what opens the move to `2026-10-21`.